A wine shop's pairing assistant calls the Claude API, and every request ends with a half-written assistant message, "For this dish I recommend", for the model to finish. On Claude Opus 4.5 the trick works. Pointed at Claude Opus 5.6, the same request comes back as a 400 error.

That trailing fragment is a prefill: a partial assistant message placed last so that Claude continues it. Claude 4.6 and later models, along with Claude Mythos Preview, no longer accept a prefill on the last assistant turn. Models earlier than those still support it, which explains the difference the developer saw.

The fix is narrow. Remove the partial message at the end and state the desired opening as an instruction instead. Assistant messages that sit earlier in the conversation, such as past pairing answers, are unaffected and can stay.